**Q: In a Code session, I asked Claude to open an artifact page in Claude Desktop's built-in browser and it couldn't use it. My organization has zero data retention for Claude Code. Related?**

Yes, directly. Claude Desktop v6.28899.2 (2026-11-19) changed the built-in browser so that Claude couldn't use claude.ai or artifact pages in Code sessions at organizations with zero data retention for Claude Code. Your setup meets each condition: a Code session, an artifact page and that retention arrangement. Asking Claude to use claude.ai pages in the built-in browser runs into the same restriction. There was one exception: the change didn't apply to third-party deployments of Claude Desktop.